**Questions and answers on running the ip-legal oss-review skill**

`/ip-legal:oss-review` is an open source license compliance skill in the ip-legal plugin of Anthropic's claude-for-legal repository on GitHub.

*What has to be in place before obligations are classified?*
The deployment model must be established first: SaaS, distributed binary, internal only, or embedded. One dependency list carries different obligations under each. The skill's quality checklist verifies that this order was followed, and it also verifies that the practice profile (the team's configuration, written by the plugin's cold-start interview) and any OSS policy were loaded.

*Why might a memo flag more packages than turn out to be problems?*
The skill treats the two possible errors as unequal. It calls over-flagging a "two-way door," since the attorney trims the list during review. Under-classifying license risk is a "one-way door." By the skill's account, a decision to ship that rests on a permissive-by-default assumption turns into a source-disclosure obligation or an injunction months later.

*How does a reader get through a long list of findings?*
Claude is told to offer a dashboard once a scan surfaces more than roughly 10 packages. The skill suggests three components: the risk distribution, a findings table with each item's severity and package version, and counts by license family. The families listed for those counts are permissive, weak copyleft, strong copyleft, AGPL, proprietary and unknown.

*Can a smaller review get the dashboard too?*
Yes. The offer also applies any time the user asks, whatever the package count.